After an acquisition, the team behind a restaurant menu-costing tool had to move from calling the Claude API directly to the parent company's Google Cloud setup. Their recipes-to-margins feature depends on Claude reasoning before it answers, and they prepared a fallback of chained prompts in case that ability was unavailable or experimental there.

The fallback isn't needed. Thinking, the feature they rely on, is stable on Claude Models on Google Cloud in both forms, Anthropic managed and Google managed. It is equally stable on the Claude API, Amazon Bedrock, Amazon Bedrock (bedrock-runtime), Claude Platform on AWS, and Microsoft Foundry, so a later move among those platforms wouldn't take it away.

Thinking is also eligible for zero data retention (ZDR), with one condition: restrictions apply to Covered Models.